During month-end close, a senior accountant has five questions about TRES Finance: the gain calculation method, when data gets processed, why a move between two company wallets was not paired, where prices come from, and how entries reach Xero.

Each maps to a setting category in the tres-settings-management skill of the TRES Finance plugin for Claude Code. Cost Basis controls how gains and losses are calculated (FIFO, LIFO, etc.), per-wallet vs org-wide, and impairment. Commit Pipeline controls the automatic data processing schedule, priority, stuck detection and sync hours. Internal Transfers controls how transfers between the org's own wallets are detected and matched. Pricing controls where asset prices come from, stablecoin pegging and swap alignment. ERP Integration controls how data syncs to accounting systems, namely NetSuite, Xero and QuickBooks.

These are five of the ten categories that the skill tells Claude to offer when a user asks about settings without specifics.